**Q: Am I right that the verifiers in math-olympiad aren't told what the other verifiers concluded?**

Yes. The math-olympiad skill, part of the anthropics/claude-plugins-official repository, calls the arrangement "dual context-isolation". Each verifier, an agent that attacks a candidate proof, is blind to two things. The first is the solver's thinking trace, which has already been stripped in step 3 of the workflow. The second is the verdicts of the other verifiers. Every verifier therefore thinks it is the first, and it receives no social proof of the "3 agents already confirmed this" kind. A related rule is that a solver cannot verify its own solution. Verification requires a different agent with fresh context.